**Do I need to install anything to scan a repo for prompts aimed at old models?**

*I've got Claude Code open in our project. Is there a plugin to hunt down, or do I script this myself?*

Claude Code already ships with the Claude API skill, and that skill includes a `prompt-audit` command. Type:

```text
/claude-api prompt-audit
```

It reads the project's prompts along with its request code and reports whatever was written for a different model. Proposed edits come back as a diff, and the command also lists the parts it deliberately left alone. Your job is to review a patch, hunk by hunk, instead of comparing a rewritten prompt against the original.